**A Python script with live output from Claude Opus 5.6**

For a console script where the reply should appear progressively, two pieces are needed: a `with` block that holds the stream and a `for` loop that prints each chunk with `end=""` and `flush=True`. The Anthropic Python SDK version for `claude-opus-5-6` reads:

```python
import anthropic

client = anthropic.Anthropic()

with client.messages.stream(
    model="claude-opus-5-6",
    max_tokens=1024,
    messages=[{"role": "user", "content": "Name three rivers in Europe."}],
) as stream:
    for text in stream.text_stream:
        print(text, end="", flush=True)
```

The context manager here is `client.messages.stream()`, and the chunks come from its `text_stream`.